**I remember code execution never appearing in Anthropic's usage report. Is it still invisible there?**

That memory fits the legacy `/v1/organizations/usage_report/messages` endpoint, which left code execution out and offered no request counts. The beta Usage and Cost Analytics API includes it. On `GET /v1/organizations/analytics/usage`, code execution comes back as usage rows whose `model` is `null`, so any code that sorts, formats or looks up model names should be ready for a missing value.

Usage rows also gained two metrics under `usage`: `requests`, the number of requests, and `total_tokens`. In the Python SDK these are `row.usage.requests` and `row.usage.total_tokens`.